Late in a deal, a banker learns that the review he planned for ten contracts must now cover several hundred, and he assumes the wait will grow in proportion. On Hebbia, the AI platform for knowledge work that is powered by Claude, the company says it works differently. Anthropic's case study on Hebbia explains that the platform handles massive document sets in parallel. Hebbia Product Manager Divya Mehta described the result this way: "running 700 rows is actually not that different than running 10." Hebbia's Matrix is the feature that lets users analyze hundreds of documents simultaneously. The case study adds that speed is paramount for Hebbia's customers. By Mehta's account, the banker's larger job should not differ much from the small one he first planned.